**Writing an error handler for rejected thinking signatures**

Error-handling code for Claude Sonnet 5.6 that matches only the first words of a thinking-signature 400 will confuse two problems. Edited history can be recovered from, by stripping thinking blocks or by resending with `prefix_mismatch_behavior: "drop_block"` under beta `thinking-binding-controls-2026-08-01`. A tampered signature fails under every value of that setting. Both messages contain ``Invalid `signature` in `thinking` block``, so the handler has to read further. It should treat the error as a history edit only if the text continues with "The block is bound to a different conversation".